**Why one more server affects all the others**

Adding a server is not an isolated decision. Whatever you configure in a client feeds into the same model context, so exposure accumulates: each new install widens the surface that the servers already there must face. A single bad server can even steer how the agent handles another server's tools. For this reason, users of the Model Context Protocol (MCP) are advised to keep the roster of configured servers small.